**Q: My MCP client requests the server's tool list again and again, and the answer rarely changes. Am I allowed to cache it, or does that break the change notifications?**

You can cache it. The Model Context Protocol (MCP) specification, version 2026-07-28, supports caching for some results, including `tools/list`, so that clients can store a response and cut down on unnecessary re-fetching. The server attaches caching hints to the result, telling the client how long it may treat it as fresh and who may share it.

Caching doesn't conflict with change notifications, the messages a server pushes when something changes. The two mechanisms are complementary and can coexist. Caching covers only certain operations, so don't assume that every MCP result can be stored.